**Q: Our hook names Kubernetes Jobs after the session ID and re-opened sessions get stuck. What should the name be?**

Build it from the order ID. In Claude Code self-hosted environments (public beta, Team and Enterprise plans), `CLAUDE_RUNNER_ORDER_ID` is unique per spawn request, while `CLAUDE_RUNNER_SESSION_ID` repeats whenever the same session is requested again, such as when a user messages it after its runner has exited. Derive every workload name or dedup key in the `spawn-runner` hook from the order ID:

```bash
name="runner-${CLAUDE_RUNNER_ORDER_ID}"
```

If your hook also waits around, change it to exit as soon as the workload is submitted. A waiting hook delays the next hooks of the orchestrator, the process that runs it for each spawn request.